Knowledge of real-world deployment constraints, and the willingness to help move proposals ahead, are what contributors from regulated institutions can offer the Model Context Protocol (MCP) community. Such contributors are particularly welcome in the Financial Services Interest Group, or FSIG. Working at a regulated institution is not a condition of joining, since the group admits anyone through `#financial-services-ig` on the MCP Contributors Discord.